Running `ant auth status` answers two questions about the `ant` CLI's login to the Claude API: which organization it is logged in to, and which workspace.

```bash
ant auth status
```

The check is handy before passing CLI credentials to `curl` through `ant auth print-credentials --access-token`. The command also gives a warning when an environment variable is overriding the login.